# Worked example: a daily sales report with a template and a prefill

This example pairs two Claude API prompting techniques: an XML template in the `User` turn and a prefill, which is developer-written text that opens the `Assistant` turn. It applies only to models that accept prefills. Claude 4.6 and later models and Claude Mythos Preview do not.

**The `User` turn** asks for today's sales report and lays out the whole structure:

```text
Generate today's sales report.

Structure the report like this:

<report>
    <summary>
        <metric name="total_revenue">$0.00</metric>
        <metric name="units_sold">0</metric>
        <metric name="avg_order_value">$0.00</metric>
    </summary>
    <top_products>
        <product>
            <name>Product Name</name>
            <revenue>$0.00</revenue>
            <units>0</units>
        </product>
        ...
    </top_products>
    <regional_performance>
        <region>
            <name>Region Name</name>
            <revenue>$0.00</revenue>
            <growth>0.0%</growth>
        </region>
        ...
    </regional_performance>
    <action_items>
        <item>Action item.</item>
        ...
    </action_items>
</report>
```

Values such as `$0.00`, `0`, `0.0%` and `Product Name` are placeholders that illustrate each field's format. Every `...` marks the preceding element as repeatable.

**The prefill** copies the first characters of that template:

```xml
<report>
    <summary>
        <metric name=
```

**Claude's reply** picks up at the exact spot where the prefill stopped:

```xml
"total_revenue">$842,567.00</metric>
        <metric name="units_sold">15,238</metric>
        <metric name="avg_order_value">$55.29</metric>
    </summary>
```

The opening tags do not appear again, so the full report is the prefill followed by the reply. No friendly preamble comes first either, because starting the turn inside the XML bypasses it and holds Claude to the structure. The remainder of the reply fills in the products, regions and action items, then closes with `</report>`.